**A caption with the wrong sample size**

To argue for tracking cost per job in a used-machinery price scout, an engineer reuses Anthropic's WideSearch cost-concentration chart and captions it "200 problems." WideSearch is a broad web-research benchmark, and 200 is the size of Anthropic's effort runs on it.

The chart has a different origin. It comes from a separate run of 20 problems, 3 runs per problem, on August 3 to 4, 2026, costed from per-request billing records. Of those 60 runs, 59 are covered. The sixtieth has no cost recorded with its result and is left out. It was billed $10.91 USD of the $432.31 USD total.

An accurate caption reads "20 problems, 59 of 60 runs, costed from billing records." The engineer should also keep the chart apart from the 200-problem results of August 1 to 2, 2026.